**Scripts in the mcp-builder package.json template**

The `scripts` block of the package.json template in the mcp-builder skill's v1 Node/TypeScript MCP guide (anthropics/skills) defines four commands:

```json
"scripts": {
  "start": "node dist/index.js",
  "dev": "tsx watch src/index.ts",
  "build": "tsc",
  "clean": "rm -rf dist"
}
```

`start` runs the built file in `dist`, `dev` runs the source entry point with `tsx watch`, `build` invokes the TypeScript compiler, and `clean` deletes the `dist` directory. Anthropic's guide is meant only for MCP server projects that already depend on v1 of `@modelcontextprotocol/sdk`.